The README of the Common Room plugin for Claude says that individuals whose data appears in Common Room's enrichment database have the right to request deletion from it under applicable privacy laws. They can ask to opt out of the sale of their data through the Zoom Common Room data subject rights request form at zoom.us/dsar-form. In California, individuals can also use the state's Delete Request and Opt-Out Platform (DROP) to submit one deletion request covering all registered companies, including Common Room.